Credentials never appear in the Python code of a GitHub Actions job that federates to the Claude API. The workflow sets the Workload Identity Federation (WIF) variables, including the rule, organization, service account, workspace and token file, and the Anthropic Python SDK finds them in the environment. Creating the client is therefore just `anthropic.Anthropic()`, after which a request to `claude-opus-5-6` is an ordinary call:

```python
import anthropic

client = anthropic.Anthropic()
message = client.messages.create(
    model="claude-opus-5-6",
    max_tokens=1024,
    messages=[{"role": "user", "content": "Hello, Claude"}],
)
reply = next(block.text for block in message.content if block.type == "text")
print(reply)
```